`claude_code_self_hosted_runner_session_idle_seconds` is a Prometheus metric served by each runner in a Claude Code self-hosted environment (public beta, Team and Enterprise plans). Every session the runner holds gets its own series. The value is `0` while the session is busy and otherwise counts the seconds since the session went idle. A runner that shows no series isn't held by any session. A runner whose metrics don't answer at all may have had its process exit.